Before a sprint starts, a backend engineer is asked to gather everything the Linux client will need in order to get into Zoom meetings, including sessions that the app must open as the host.

The Zoom plugin's "Meeting SDK Linux 5-Minute Preflight Runbook", part of Anthropic's `knowledge-work-plugins` GitHub repository, lists the required credentials:

- The Meeting SDK app credentials, which are a Client ID and Secret.
- A Meeting SDK signature, or JWT, generated by the backend.
- The meeting identifiers, namely `meetingNumber` and the password.
- A ZAK, a credential used for host start flows, when needed.

Two items bear directly on her task. The signature is backend-generated, so producing it falls to her service. The sessions that the app opens as host are the host start flows for which the runbook lists the ZAK.